A contract-drafting assistant opens each session on Claude Haiku 5.5. Before passing a tricky clause to Claude Opus 5.5, its harness rewrites an earlier user message to tidy the wording. The developer assumes the stronger model gives the conversation a clean slate.

Preserved thinking on the Claude API doesn't reset on a model switch. Each `thinking` block's `signature` records the model that produced it and the conversation before it. On replay, the API first runs the model check (can this model read the block?) and then the prefix check (is the earlier conversation unchanged?). Claude Opus 5.5 reads Claude Haiku 5.5's blocks, so it goes on to run the prefix check on them, and the rewritten message fails it.

Moving the session up to a model that reads the earlier blocks therefore keeps the edit visible. The harness should send the history unedited and append any clarification as a new message.